**Suppose Claude calls `switch_tab` with a `tab_id` containing a newline. The limits only cover what my app sends, so can I reply with normal tab state?**

The limits reach Claude's input too. In the Claude API's browser use tool (`browser_toolset_20260801`), the API renders the `tab_id` passed to `switch_tab` or `close_tab` into the result text, so that value must meet the same rules as one in a `browser_state` block (your tab report). It must be non-empty, at most 4,096 characters, and free of control characters, including newlines, and of Unicode line or paragraph separators.

Validate the input before acting. When it violates any rule, answer with an error result: ordinary error text in `content`, `is_error: true`, and no `browser_state` block.